An application that needs Claude to save information in one session and read it in a later one can use a built-in tool on Claude Platform instead of defining its own schema. The developer supplies the storage, and in four of the SDKs a shipped helper processes Claude's read and write calls against it. This is the memory tool. It belongs to the client tools, which the developer's code runs, unlike server tools such as web search that Anthropic executes.